Following a merger, a freight-brokerage team learns that its deployment helper may have to move from Amazon Bedrock to Microsoft Foundry or Google Cloud. The helper lets Claude request shell commands, and the lead developer wants to know whether that capability would survive the move.

The capability is the bash tool, a client tool in which Claude names a command and the application runs it in its own bash session. It is a stable feature on each of these platforms:

- Claude API
- Amazon Bedrock
- Amazon Bedrock (bedrock-runtime)
- Claude Platform on AWS
- Claude Models on Google Cloud (Anthropic managed)
- Claude Models on Google Cloud (Google managed)
- Microsoft Foundry

Both candidate destinations appear on the list, including the two ways of running Claude on Google Cloud. The availability of the bash tool therefore doesn't decide the team's choice between them.